# Worked example: verifying a Docker Compose MCP tunnel behind a forward proxy

Priya runs a Claude Enterprise MCP tunnel stack with Docker Compose on a single host. Her network team routes outbound traffic through an HTTP forward proxy, which is separate from the stack's own proxy, `mcp-proxy`. She has set the forward proxy's address, applied the change, and confirmed with the tunnel client's `doctor` command that the client uses it. What remains is verification.

She changes to the deployment directory, because the Compose command has to run there, and filters the log of the tunnel client, the service that connects to Anthropic:

```bash
docker compose logs tunnel-client | grep -E "relay authenticated|at capacity"
```

The pattern matches one phrase she wants and one she doesn't. `relay authenticated` tells her that Anthropic accepted the connect token, the credential that the tunnel client presents. `at capacity` must be absent for the check to pass.

Priya then asks two questions of the output:

1. Do the `relay authenticated` lines list her route names? They do.
2. Does any line contain `at capacity`? None does.

Those two answers are the whole pass condition for the Docker Compose connection check. Had a route name been missing, or had an `at capacity` line appeared, her output would have differed from the expected result, and she would have investigated the connection first.

With the log in order, she performs the final verification step for a forward proxy setup and tests the tunnel with a tool call.